Entering new markets alters which regulations apply, so teams revise their regulatory footprint. More negotiation hardens positions, so they revise their data processing agreement (DPA) playbook. Shifts in the data landscape lead them to update data subject access request (DSAR) response timing and the systems list. These three parts of the practice profile are the ones people adjust most, according to the cold-start-interview skill in the privacy-legal plugin of Anthropic's claude-for-legal repository.